Sometimes a kitesurfing forecast app shows its go-or-stay card, and sometimes its parser throws an error on the very first piece of the reply. The app, running on `claude-opus-5-6`, gives Claude a wind-lookup function with validated inputs and also demands a fixed shape for the final recommendation. The parser takes the first content block and treats it as the recommendation.

The request combines both structured outputs features: strict tool use (`strict: true` on the tool) and JSON outputs (`output_config.format`). With both enabled, Claude might call the tool first, which arrives as a `tool_use` block, or it might respond with the JSON, which arrives as a `text` block. The parser wrongly assumed that the second case always happens.

The repair is to inspect the type of every block before acting. A `tool_use` block goes to the code that runs the wind lookup, and a `text` block goes to the JSON parser.